Before judging any new drug, a medical affairs director needs to know how well patients do on today's treatment and why earlier attempts in the disease fell away. Those questions concern the whole field, so the asset-comps skill in the anthropics/life-sciences repository has Claude research them once in its Research phase rather than per competitor. The skill labels this block "Landscape (once, not per competitor)".

It holds four items. The first is what the current standard of care (SOC) achieves, including the share of patients reaching treatment goals. The second is unmet needs. The third covers combinations, both approved and in development. The fourth is why withdrawn or failed programs stopped. The director gets this background in a single pass, separate from the drug-by-drug findings.